# Documents that stand on their own

A formative check built by Anthropic's `k12-check-for-understanding` skill, part of the anthropics/k12-teacher-skills repository, consists of a student HTML file and a teacher HTML file. Several of the skill's rules make each document complete in itself and consistent with its partner.

Rendering comes first. Neither file may rely on external CSS, fonts or scripts, so all styling lives in an inline `<style>` block. A common base sets a Georgia serif typeface. The student version adds a 700px maximum width, a name line, response lines and print styles, while the teacher version adds an 800px maximum width, a meta grid, tables and colored callouts.

Figures must also survive being read as text, where an inline `<svg>` reveals nothing of its content. Each one therefore holds a `<title>` naming its structure as the item reads it ("4 groups of 3 dots each", not "dice") and a `<desc>` with the detail needed to work the item, both at the grade's reading level. A screen reader announces them because the figure has `role="img"` and an `aria-labelledby` attribute referring to both. When an answer turns on a property found only in the figure, the stem names it too.

That figure markup is identical in the two files, as are the prompts, the choices and their order. Claude is told to write item text once and reuse it, which the skill says makes the handout safe to pass on unredacted.

Finished files are written into `$OUTPUT_DIR` after `mkdir -p "$OUTPUT_DIR"`, and Claude lists the directory to confirm both are present and non-trivial. The runtime delivers from there and not from `/tmp`. Without `$OUTPUT_DIR`, both documents appear inline in the reply, clearly separated.